While reviewing results for a hiking-trail describer built on the Claude API, a developer spots a small tag reading "mixed" next to round three and cannot tell whether it refers to scores, test cases or something else.

It refers to models. In the hillclimb report's `state.json` (schema `hillclimb/v2`), a variant is one version under test, and its optional `model` field holds the distinct `row.model` values found in that variant's results:

```ts
model?: string | string[]
```

The field may be a single string or an array of strings. Once it contains more than one model, the report puts a "mixed" chip on the variant. For the trail describer, the chip means that round three's rows were not all produced by the same model, and the values in `model` show which ones were involved.